The asymmetric vote in the math-olympiad skill sets different thresholds for accepting and rejecting a competition proof: "4-to-confirm, 2-to-refute." Four verifiers must support the proof for it to be confirmed, whereas two dissenting verifiers are enough to refute it. The skill, part of Anthropic's claude-plugins-official repository, explains the effect this way: one flaky verifier does not kill a correct proof, but two dissents do.